`OTEL_LOG_TOOL_DETAILS=1` makes Claude Code's OpenTelemetry export include MCP server names and tool names, both in tool events and on the cost and token counters. OpenTelemetry export has to be configured for this to record anything. Aggregating those names in your collector shows which MCP servers and tools the organization's users invoke.

```
OTEL_LOG_TOOL_DETAILS=1
```